The retained earnings (RE) formula appears in two forms in the 3-statement-model skill's formula reference, in Anthropic's anthropics/financial-services repository. The dedicated schedule adds stock-based compensation (SBC) along with net income, both taken from the income statement (IS):

```
Beginning Retained Earnings
+ Net Income (from IS)
+ Stock-Based Compensation (SBC) (from IS)
- Dividends
= Ending Retained Earnings
```

The core linkages summary states a simpler version with no SBC term:

```
Retained Earnings:    Prior RE + Net Income - Dividends = Ending RE
```